Loomi Connect, the Claude marketplace plugin that lets Claude work with Bloomreach Marketing and Search accounts, lists the following eight tools among others:

```
get_autosuggest_results
get_discovery_api_requests
get_discovery_brand_performance
get_discovery_category_performance
get_discovery_category_performance_table
get_discovery_experiment_report
get_discovery_media_rule
get_discovery_multi_slot_customizations
```

Seven of the eight start with the prefix `get_discovery_`, and `get_autosuggest_results` is the one whose name does not follow that pattern.